Priya builds a desktop assistant that loads workflow instructions from a remote server. To save memory, her code discards the server's description of each workflow once the instructions reach the model. Ten turns later the model asks for a supporting checklist, and the app has nothing left to check that file against.

Her app is a host under the MCP Skills extension (`io.modelcontextprotocol/skills`), which lets MCP servers serve Agent Skills: directories containing a `SKILL.md` file and optional supporting files. The description she discards is the skill entry, returned by `skills/list` or `skills/get`. A host acting on a skill retains the entry it used to load that skill, and the period lasts at least until the skill's `SKILL.md` leaves model context. Priya should hold the entry for that whole time, since later reads are resolved against its manifest. SDK and host support for the extension is still being implemented.